**Q: If the Compliance API returns `200` for an Artifact version download, I can assume the whole body arrived, can't I?**

No. On `GET /v1/compliance/apps/code/artifacts/{artifact_id}/versions/{version_id}`, an error that occurs after the download has started stops the body early, with the `200` status already sent. This happens, for example, when a file stored compressed is too large once decompressed. A download that runs past a time limit stops the same way, so a large ZIP archive can end early, for example on a slow connection.

The body is streamed in chunks with no `Content-Length`. For a single file that has no `Content-MD5` checksum header, the only sign of trouble is a transfer that aborts before its last chunk. Treat a download that aborts this way as failed.